**The old fingerprint as the selector under Certificates**

The old fingerprint is the value recorded at the start of a CA replacement on a Claude Enterprise MCP tunnel. It comes back near the end: an Owner opens the tunnel's page from **Organization settings > Tunnels** in claude.ai and, under **Certificates**, revokes the certificate authority (CA) with that fingerprint. Both "Replace your own CA" and "Replace the CA of your server certificate" work this way, and both wait for the tool-call test to pass. Requests fail immediately on any install still using a revoked CA.